**Review notes: adding "sign in with Claude" to a web login page**

A teammate proposed a design for signing in with Claude, the beta feature that lets users log in to an application with their Claude account. The design adds a Claude sign-in button, sends the user to Claude, exchanges the returned code for an ID token, and finds or creates the account. These were the reviewer's comments.

**1. Check request and token values against the defined set.** The draft copied its scope and claim names from an integration with another login provider. Signing in with Claude has its own published list of scopes, tokens, and claims, and those are the values that sign-in requests and ID tokens use. Compare each name in the draft with "Sign-in scopes, tokens, and claims" before merging.

**2. Request the email address and name if account creation needs them.** Claude's approval page asks the user for an account identifier, and it adds the email address and name only when the app requests them. The app receives what the user approves and never receives their Claude credentials.

**3. Keep PKCE in the flow.** Each sign-in uses Claude Platform OAuth as an OpenID Connect authorization code flow with Proof Key for Code Exchange (PKCE), with Anthropic as the OpenID provider.

**4. Plan for testing status.** A newly registered app admits only its test users. Other people can sign in after the team publishes the app and Anthropic reviews it.

**5. Add a second login method.** Some people in Claude Enterprise organizations can't sign in with Claude, even when they signed up that way earlier, so every account needs another way in.